Before automating Claude configuration edits for a sports league's staff, a developer wants to predict which setups her tool can't touch. So far she has found them by trial and error, one `400` at a time.

In the Claude Tag API (beta, Claude Enterprise organizations only), what a Bundle is attached to can block editing. A Bundle holds instructions, repositories, plugins, credentials, and domain entries. Attachments that the API doesn't support editing, and that produce `bundle_attachment_not_supported` with status `400`, include:

- the organization
- an environment
- a member's account
- a project
- a member's one-to-one chat with Claude
- an Enterprise Grid as a whole

The error message introduces these with "such as", so her tool should still handle the code wherever it appears. For such a Bundle, the API can delete credentials, and every other change happens in claude.ai.